The Claude Academy course "AI Fluency for educators" has a listed length of about 1.5 hours and contains 1 quiz. Learners who finish the course have the opportunity to take a final assessment, and through it they can earn a completion badge. The course is aimed at faculty, instructional designers, and education leaders.